The Claude Compliance API, on Claude Enterprise, lets Claude make conversation content and activity events available to a security or compliance tool. Two conditions come first, according to Anthropic's Claude changelog: the organization's Primary Owner must turn on the Claude Compliance API, and the tool must be connected. Over 100 security and compliance tools integrate with the API.